**We've piled up lots of message batches, and I'd rather not write cursor bookkeeping to walk them all. Is there a helper in the Java library?**

There is: `autoPager()`. In the Anthropic Java SDK, `client.messages().batches().list()` returns a `BatchListPage`, and calling `autoPager()` on it iterates through the results of all pages, fetching more pages as needed. With the synchronous client, you can consume it as an Iterable of `MessageBatch` items or as a Stream.

```java
import com.anthropic.models.messages.batches.BatchListPage;
import com.anthropic.models.messages.batches.MessageBatch;

BatchListPage page = client.messages().batches().list();

for (MessageBatch batch : page.autoPager()) {
    IO.println(batch);
}

page.autoPager()
    .stream()
    .limit(50)
    .forEach(batch -> IO.println(batch));
```

`IO.println` is JDK 25 style, so swap in `System.out.println` on earlier Java versions. The asynchronous client differs: there, `autoPager()` returns an `AsyncStreamResponse` that you subscribe to.